Reaching Final does not depend on SDK implementations for a Model Context Protocol (MCP) Specification Enhancement Proposal (SEP), but it does depend on a finished reference implementation, which can stay in its fork, standalone repository or SDK branch. The original pull request gains a changelog entry, specification prose, required documentation edits and `schema.ts` changes with regenerated output, all from the author. Standards Track proposals whose protocol behavior is observable also need `sep-NNNN.yaml` and a conformance scenario merged. This work follows once the SEP's status is `accepted`.